**Q: I'm investigating an incident and have a pile of Claude Cowork events in our SIEM. How do I work out which ones came from the same user request?**

Group them by the `prompt.id` attribute. In Claude Cowork's OpenTelemetry events, available on Team and Enterprise plans, every event triggered by a single user prompt shares the same `prompt.id`, so you can reconstruct everything Claude did in response to one input.

Start from an event you care about, such as a failed tool call, read its `prompt.id`, and filter on that value to pull up the related events. How much content those events show, such as prompt text and tool parameters, depends on your content capture setting.